A network engineer at a media company blocked `curl` for Claude Code across the organization, then saw a command of the form `sh -c 'curl …'` slip past the block. His configuration, saved in server-managed settings (central settings for Claude for Teams and Claude for Enterprise organizations), contained this rule:

```json
{
  "permissions": {
    "deny": [
      "Bash(curl *)"
    ]
  }
}
```

The rule behaved as designed. `Bash(curl *)` matches `curl` as Claude writes it, so it depends on the text of the command and misses the version wrapped in `sh -c`. What he needs is network enforcement that doesn't depend on the command text. In Claude Code that comes from adding a sandbox block with `allowManagedDomainsOnly`. An Owner or Primary Owner makes the change at **Organization settings > Claude Code > Managed settings** in the claude.ai console.